A team commits a release approval hook to its repo's `.claude/settings.json`, and Claude Code never runs it. Hooks in user and local settings are silent as well, while Agent SDK hooks, hooks written in managed settings and hooks from plugins force-enabled by those managed settings keep firing. Moving the gate into the `hooks` block of the managed settings, which the platform team deploys, keeps it enforced. The policy behind this split is `"allowManagedHooksOnly": true`.